A multiplayer agent runs under its own identity, and that has a practical consequence for the people who work with it. According to the Claude Academy course Building Effective Human-Agent Teams, the team can decide together what the agent has access to and which tools it can use. A single-player agent differs here, since it simply has the credentials of its user.